The Code of Conduct of Anthropic's GitHub repository anthropics/claude-for-legal leaves enforcement decisions to the project maintainers. Participants who violate it may be warned, temporarily banned, or permanently removed from project participation, as the maintainers determine. The document also holds maintainers to account: those who do not follow or enforce the Code of Conduct may face the same consequences.